Credentials other than API keys are not automatically exempt from the Claude API restrictions on Claude Managed Agents (beta) cloud sandboxes with `limited` networking. Claude API access tokens and other Claude credentials can also fail on the restricted calls. Changing the kind of credential in sandbox code therefore doesn't necessarily avoid an error; moving the affected call out of the sandbox is what keeps it working.